An earlier `"allow"` or `"deny"` loses its place as soon as a tool call's result appears in the TypeScript reference custom tool loop for Claude Managed Agents (beta). Confirmations are written only when no state exists yet, but results are written unconditionally:

```typescript
states.set(event.mcp_tool_use_id, "closed"); // on agent.mcp_tool_result
```

The same assignment happens with `event.tool_use_id` on `agent.tool_result` and with `event.custom_tool_use_id` on `user.custom_tool_result`. In all three cases the call's final state is `"closed"`.